**I'm fairly new to Google Ads and my conversion numbers look off. Some seem to be missing and some may be counted twice. Can the Google Ads Optimizer plugin help me work out why?**

Those symptoms match google-ads-conversion-qa, a skill in the Google Ads Optimizer plugin that Automations.app offers through the Claude marketplace. The skill diagnoses Google Ads conversions that are inaccurate or missing, and it also diagnoses duplicate actions, tracking lag and poor lead quality. Your missing conversions and your suspected double counting both sit within that list. Validating conversion tracking is one of the plugin's stated purposes, alongside auditing campaigns and prioritizing profitable improvements.